**The golden set in launch-your-agent**

A "golden set", in Q2b (evidence) of the launch-your-agent interview for Claude Managed Agents, is 2–5 real past cases with known-good results. One case becomes the kickoff input for v0, the first version, and the others are held back. After the rubric passes on case 1, the held-back cases run as additional sessions and are compared with what the founder actually did. The build sheet records where the cases live, which session IDs were eval runs, and the verdict for each case.